# Pre-Launch Checklist: Caching and Failure Paths for a Claude API Python App

Work through these items before an application built on the Anthropic Python SDK goes live.

## Prompt caching

Prompt caching is a prefix match, so any changed byte invalidates what follows it.

- [ ] Logs record all three input counts from `response.usage`. They are `cache_read_input_tokens` (served from the cache), `cache_creation_input_tokens` (written to it) and `input_tokens` (uncached).
- [ ] Cost estimates price each count separately. Uncached tokens cost the full rate and cache writes cost roughly 1.25x. Cache reads are cheaper by an amount that varies with the model, so the estimate uses the figure for the model in use.
- [ ] A test repeats a request with the same prefix and checks that `cache_read_input_tokens` rises above zero. A persistent zero indicates a silent invalidator, meaning something that changes the prefix unnoticed.
- [ ] The system prompt contains no UUID and no `datetime.now()` value.
- [ ] Every `json.dumps()` call that feeds the prefix sorts its keys.
- [ ] The tool set is the same from one request to the next.

## Error handling

- [ ] `anthropic.BadRequestError` is caught, and its `e.message` is logged, since that field explains the bad request.
- [ ] `anthropic.NotFoundError` prompts a check for an invalid model or endpoint.
- [ ] `anthropic.APIConnectionError` is treated as a network problem, for example a dropped internet connection.
- [ ] `anthropic.APIStatusError` comes after specific handlers such as `RateLimitError` and branches on the status:

```python
try:
    response = client.messages.create(...)
except anthropic.RateLimitError:
    print("Rate limited.")
except anthropic.APIStatusError as e:
    if e.status_code >= 500:
        print(f"Server error ({e.status_code}). Retry later.")
    else:
        print(f"API error: {e.message}")
```

Statuses from 500 up are server errors that warrant a later retry. The remaining ones are reported through `e.message`.